Level 3, manual command invocation, is the third testing level in testing-strategies.md, a reference of the command-development skill in Anthropic's plugin-dev plugin. At this level a developer runs the slash command by hand in Claude Code and tests three things. The command should appear in the list shown by `/help`, it should execute without errors, and its output should be what was expected.